**List Plugins (Claude API)**

List Plugins is the Claude API endpoint that returns the Plugins created under an organization, ordered newest first.

```
GET /v1/organizations/plugins
```

Its results cover two groups. One is the Plugins in the organization's own plugin marketplaces, and the other is the Plugins in members' personal plugin marketplaces. A Plugin in the list is therefore not necessarily owned by the organization itself.